The operations director of a firm that already subscribed to Paxton had a budget question: would using Paxton inside Claude mean a second bill and new logins for everyone? According to the Paxton Legal Research listing in the Claude marketplace, existing Paxton customers connect and sign in with their Paxton account. MCP, the connection that links Paxton to Claude, is included without a separate MCP fee. The connector uses the customer's existing account and organization access. For her firm, that meant each lawyer would connect Paxton Legal Research in Claude and sign in with the Paxton account they already had. The listing adds that Claude workspace administrators may need to enable the connector, so she checked with the person who managed the firm's Claude workspace.